Structured outputs suit sorting work in which software, not a person, reads the result. The feature is stable on Claude Platform. A developer attaches a JSON schema, a description of the fields and types the answer should have, to the request, and Claude's response then follows that schema. Customer feedback is a typical input: Claude assigns the feedback to a category, and because that category arrives in a field the developer defined, application code can act on it.